**Which component keeps memory stores in sync on self-hosted Claude Managed Agents, the server or the workers?**

The workers do. On a self-hosted Claude Managed Agents server, your own workers sync memory stores, so they need to be ready for that job if any of your agents use memory. The preparation is the same as for memory stores in self-hosted sandboxes. If you've already set up workers that way with the hosted service, the steps will be familiar.

One related point for a migration: a self-hosted server starts empty and can't import resources from the hosted service. Create your memory stores again on the new server and update their IDs in your client.